The security policy of the Anthropic SDK for Rust defines its scope as the code in the anthropics/anthropic-sdk-rust repository. Vulnerabilities in third-party dependencies are handled differently: the policy says they should be reported to the upstream maintainer. Anthropic adds that it appreciates a heads-up when the reporter believes such a vulnerability affects this project.